**Q: The general tool properties list has `strict`, `input_examples` and `allowed_callers`. Safe to copy all three onto the computer use entry?**

No. `computer_toolset_20260801` and `browser_toolset_20260801` are client toolsets on the Claude Messages API, single entries whose member tools have Anthropic-defined schemas, and they refuse several options that user-defined tools accept. Each of these returns an `invalid_request_error`:

- `strict: true`
- `input_examples`
- a code execution caller in `allowed_callers`, which is how programmatic tool calling is set up

You may include `allowed_callers`, but `["direct"]` is its only accepted value on these entries, so code in the code execution sandbox can't call the members. The other optional fields a toolset entry takes are `configs` and `cache_control`.